# Lookup table: MCP helper names by Anthropic SDK language

When an application manages its own Model Context Protocol (MCP) client, for example for a local stdio server, the Anthropic SDK's client-side helpers convert what the client returns into Claude API types, which removes manual conversion code. Three of those conversions are listed below.

- **Tools** become Claude API tools for the tool runner, the SDK feature that handles tool execution automatically.
- **Prompt messages** become messages in Claude API format.
- **A resource** becomes a Claude API content block.

| Language | Tools | Prompt messages | Resource to content block |
| --- | --- | --- | --- |
| Python | `async_mcp_tool(tool, mcp_client)` | `mcp_message(message)` | `mcp_resource_to_content(resource)` |
| TypeScript | `mcpTools(tools, mcpClient)` | `mcpMessages(messages)` | `mcpResourceToContent(resource)` |
| C# | `BetaMcp.ListToolsAsync(mcpClient)` | `BetaMcp.Messages(messages)` | `BetaMcp.ResourceToContent(resource)` |
| Go | `mcp.NewBetaTools(tools, session)` | `mcp.ToMessage(message)` | `mcp.ResourceToBlock(resource)` |
| Java | `BetaMcp.mcpTools(tools, mcpClient)` | `BetaMcp.mcpMessages(messages)` | `BetaMcp.mcpResourceContents(resource)` |
| PHP | `BetaMcp::tools($tools, $mcp)` | `BetaMcp::message($message)` | `BetaMcp::resourceToContent($resource)` |
| Ruby | `Anthropic::Mcp.tools(tools, mcp_client)` | `Anthropic::Mcp.message(message)` | `Anthropic::Mcp.resource_to_contents(resource)` |

Converted tools go to the beta tool runner, whose entry point is `client.beta.messages.tool_runner()` in Python, `client.beta.messages.toolRunner()` in TypeScript, `client.Beta.Messages.ToolRunner()` in C#, `client.Beta.Messages.NewToolRunner()` in Go, `client.beta().messages().toolRunner()` in Java and `$client->beta->messages->toolRunner()` in PHP.

Names don't carry over mechanically between languages. Go's content helper ends in `Block`, Java's and Ruby's end in the plural "contents", and the C# tool helper takes the client as its only argument.